**Sample input struct: one mandatory field, one not**

*Go SDK, Claude tool runner. Show me tags for a required string plus an optional two-choice string.*

A weather tool's input struct covers both cases. The beta tool runner generates the tool's JSON schema from these tags:

```go
type GetWeatherInput struct {
	Location string `json:"location" jsonschema:"required" jsonschema_description:"The city and state, for example, San Francisco, CA"`
	Unit     string `json:"unit,omitempty" jsonschema:"enum=celsius,enum=fahrenheit,description=Temperature unit"`
}
```

`Location` is the only required field. It carries `jsonschema:"required"`, and its description sits in a separate `jsonschema_description` tag. `Unit` is optional: it has no `required`, and its JSON tag includes `omitempty`. The two choices appear as repeated `enum=` entries, `celsius` and `fahrenheit`, followed by an inline `description=` within the same `jsonschema` tag.